**Evaluating newer Claude models, including Fable and Mythos. Which ones past the 4-series keep fine-grained tool streaming?**

Fourteen models beyond the 4-series support it, across five families:

- Opus: `claude-opus-5`, `claude-opus-5-5`, `claude-opus-5-6`
- Sonnet: `claude-sonnet-5`, `claude-sonnet-5-5`, `claude-sonnet-5-6`
- Haiku: `claude-haiku-5-5`
- Fable: `claude-fable-5`, `claude-fable-5-1`, `claude-fable-5-2`
- Mythos: `claude-mythos-5`, `claude-mythos-5-1`, `claude-mythos-5-2`, `claude-mythos-preview`

Fine-grained tool streaming passes a tool's input to your client while the model is still generating it. In the Claude API, you switch it on per user-defined tool with `eager_input_streaming: true` on a streaming request. The input isn't validated first, so your client may receive partial or invalid JSON.